Nothing is reachable until it is opted into: that is how the stricter of the two Claude Managed Agents network policies behaves. A developer can name individual hosts in `allowed_hosts`, switch on `allow_package_managers` for package registries, or switch on `allow_mcp_servers` for the agent's MCP endpoints. Each field is optional, and both flags stay `false` when left out. The example opens one host and nothing more, using the environment's `limited` type:

```json
{ "networking": { "type": "limited", "allowed_hosts": ["api.example.com"] } }
```